# Four mistaken beliefs about Claude structured outputs

Structured outputs on the Claude API make responses follow a schema. The feature has two parts: JSON outputs (`output_config.format`), which set the format of the response, and strict tool use (`strict: true`), which validates tool names and inputs. Each belief below leads to a wrong estimate or a missing check.

**"Any JSON Schema document will be accepted."** Standard JSON Schema is supported, but only within the platform's JSON Schema limitations and its complexity limits. A schema reused from another system needs comparing against both.

**"The size of the schema has no effect on response time."** Before Claude starts, the API compiles a JSON output schema. For a large schema, that step can add latency.

**"Asking for a format is free on the input side."** The request picks up an additional system prompt, added automatically, that explains the output format to Claude. Input tokens go up slightly as a result, and they are charged like those of any system prompt.

**"Whatever the schema says is checked, and a mismatch costs nothing."** Both halves are wrong. String lengths are not enforced by the API, nor are some nonstandard keywords, so application code has to validate those values itself. This holds for JSON outputs and equally for strict tool inputs. As for cost, Claude is in rare cases unable to match the schema, and the request might still be billed. On models later than Claude 5.5, a stop reason can signal when a response did not match.

A budget for a JSON outputs feature therefore has a line for the format prompt and an allowance for rare mismatches, and the code has a validation step of its own.